Finance wants one figure for how much cheaper the Claude-based newsletter editor has become. The developer has three encouraging results, one from each round of choices, and is tempted to stack them into a single percentage.

That total would be inflated. Three sequential selections, each made on the data that chose it, overstate the combined win. The figure to report comes from the joint confirm, Step 5 of the eval-driven cost-reduction search order. It is a pre-registered run of the full model, prompt and effort configuration, re-sampling effort around the chosen point at n>=3, on held-out cases if any exist.

The confirm reports against the same three adoption gates used in every round: quality band, cost margin and mechanism. The developer sends finance the confirm's number as the headline and expects some shrinkage from the per-round selection scores.